Limiting Access Transparency results to a time window, or stepping through them page by page, takes nothing specific to the feature. Queries for `anthropic_access` activities, which log Anthropic employees viewing covered content, follow the conventions of the rest of the Compliance API Activity Feed. Responses arrive in the shared envelope of `has_more`, `first_id`, and `last_id`, pagination works the same way, and the date range is set with `created_at.gte` and `created_at.lt`.